A survival-skills blog records token counts from each non-streaming Claude response. Since backup models were added for declined drafts, the editor wonders whether the recorded number covers every attempt and how to tell that a switch occurred.

With the client-side refusal fallback middleware (beta), the returned message's `usage` belongs to the last request, not to all the attempts added together. Switches are visible in the message itself, which starts with one `fallback` block for each handover to another model. Two handovers give two blocks. The PHP SDK differs: it adds a block only for a retry that carried a credit token.

If the fallback list runs out and the final model also declines, the blog gets that last refusal unchanged, so its code should still test for `stop_reason: "refusal"`.